**Which agreement covers linking and billing customers?**

A developer whose app asks customers to approve charges to their Claude organizations is using software provided under the Service Specific Terms plus their own agreement with Anthropic, for instance the Commercial Terms of Service. That software is prerelease, may not fit production use, and can see its endpoints, parameters or behavior altered during the beta. This is the Beta Service status of Claude Platform OAuth, and Linked billing falls under it.